**`--beta`: comma-separated or repeated**

`--beta` passes beta names to the Claude Platform CLI, where a beta name identifies an experimental Claude API feature. For more than one beta, the flag can appear once with commas between the names:

```
--beta feature1,feature2
```

It can also appear once for each name:

```
--beta feature1 --beta feature2
```

Either form enables both `feature1` and `feature2`, which are placeholders for documented beta names.